`bedrock-mantle` is the Amazon Bedrock endpoint behind the offering called Claude in Amazon Bedrock. It uses the Messages API at the path `/anthropic/v1/messages` and streams with SSE (server-sent events). Bedrock's other endpoint for Claude, `bedrock-runtime`, works differently on both points: its APIs are `InvokeModel` and `Converse`, and it uses AWS event-stream encoding.